**Q: The tools that ship with the Claude Agent SDK don't know about my database or my team's workflows. How do I give the agent more abilities?**

You have three routes beyond the built-in tools, and each suits a different need:

1. **MCP servers** connect the agent to external services such as databases, browsers, and APIs. This is the route for your database.
2. **Custom tool handlers** let you define your own custom tools.
3. **Project skills**, loaded via setting sources, give the agent reusable workflows. This fits the team procedures you want it to repeat.

All three add to what the SDK already includes, such as `Read`, `Grep`, `Bash` and `WebFetch`, which are the same tools that power Claude Code.